**Q: How do I let clients read files from my Python MCP server by name, something like a URL pattern?**

Register a resource. FastMCP, the high-level framework in the official MCP Python SDK, exposes data as resources through the `@mcp.resource` decorator and a URI template. The Python MCP server guide in Anthropic's mcp-builder skill (in the anthropics/skills repository) gives this example:

```python
@mcp.resource("file://documents/{name}")
async def get_document(name: str) -> str:
    document_path = f"./docs/{name}"
    with open(document_path, "r") as f:
        return f.read()
```

The `{name}` variable in the template becomes the `name` parameter of `get_document`. The function uses that value to build a path under `./docs/`, then opens the file and returns its contents as a string.